**Limits of 500, 50, and 30 in a Tres Finance transaction profile**

Three aggregation limits apply to three parts of the profile. Thirty is used for top counterparties, queried once by `sender` and once by `recipient`. Fifty is used for financial actions, grouped by `type`. Five hundred is used for asset classes with their verification status:

```graphql
query {
  subTransaction(
    groupBy: ["asset.assetClass.name", "asset.assetClass.verificationStatus"]
    aggregations: [{field: id, function: COUNT, alias: "count"}]
    aggregationLimit: 500
  ) {
    groupedAggregations { groupKey results { alias value } }
    aggregationPageInfo { hasNextPage totalCount }
  }
}
```

These `subTransaction` count queries are set out in `tres-erp-rule-suggestions`, a TRES Finance plugin skill for Claude Code.